`rbac_group_order_limit_exceeded` is an error code of the beta Claude Code Managed Settings API, returned with HTTP status 400. It signals that the RBAC Group order, `rbac_group_order`, already has the most groups allowed. The fix is to delete another group's settings first. Its `details` object is a `BetaRBACGroupOrderLimitExceededErrorDetails`, which carries the same `error_code`.